**Why a larger context window shows more skill descriptions**

Starting with Claude Code 2.1.32 on February 5, 2026, people working with a larger context window saw more of their skill descriptions without truncation. The reason was a proportional rule: that release sized the room for skill descriptions at 2% of the context. The allowance that it tied to the context window is the skill character budget.